**Needs that favor a persistent Zoom connection**

A Zoom integration may need communication in both directions, or its owners may prefer not to expose a public endpoint. It may depend critically on real-time, low-latency updates, or treat security as paramount, as in banking, healthcare or finance. For each of these cases, the partner-built Zoom plugin for Claude advises against defaulting to webhooks and recommends Zoom WebSockets, advice recorded in its `setup-zoom-websockets` skill.